**December spend per department tag, in Python**

Say an eligible Claude Enterprise organization has a tag key named `department` and wants December 2026 cost for each value, including tagged chats and sessions outside projects (a beta report). After putting an Analytics API key in `ANTHROPIC_API_KEY`, it writes its own key inside the brackets, where the usual example has `cost_code`, and keeps `claude_apps` unchanged. The Usage and Cost Analytics API method is `client.beta.organization.analytics.cost.list`:

```python
client = anthropic.Anthropic()

rows = client.beta.organization.analytics.cost.list(
    starting_at="2026-12-01T00:00:00Z",
    ending_at="2027-01-01T00:00:00Z",
    group_by=["tags.claude_apps[department]"],
    limit=1000,
)
```